**Preparing export files so they import**

A renamed `.zip`, a `.zip` compressed a second time, or a Windows path of 260 characters or more are the things to rule out when a file-based claude.ai import fails in Claude Desktop on third-party (3P). Go back to the files in their downloaded form. On Windows, shorten a long path by putting the file somewhere like the Downloads folder. These rules apply to files you select with **Choose file…** in the import wizard.